**How to build an automation in Softr with Claude**

Softr is an AI app builder with a connector in the Claude marketplace. The connector gives Claude direct access to a Softr workspace, and its listing says a user can get from an idea to a working, published app within one conversation. The steps below cover one part of that work, the multi-step automations that Softr calls workflows.

1. **Connect the workspace and pick an access level.** The options are read-only, edit, and full access, and the user selects one for each workspace while connecting. All actions Claude then takes through the connector run under the user's own permissions.

2. **Describe the automation.** The connector lets Claude build workflows out of triggers, actions and branching logic, so a useful request says what should start the workflow, what should happen next, and where the path should split.

3. **Have Claude assemble it.** The workflow tools include `create_workflow`, `add_node`, `add_branch_node`, `create_branch` and `delete_node`. Two of these, `add_branch_node` and `create_branch`, carry the word "branch" and match the branching logic, while `delete_node` is the tool among these five for removing something.

4. **Test step by step.** Claude can test each step of the workflow against real data, which gives the user a chance to ask for changes before publishing.

5. **Publish when it works.** Publishing is the last stage, and the connector lets Claude carry it out once the automation works.